**Approval page and emails (Linked billing)**

The approval page and the emails of Linked billing are customer-facing: the people who see them are the customers of an app that uses Linked billing in Claude Platform OAuth. A developer who is familiar with both is able to support those customers. Claude Platform OAuth is a Beta Service, that is, prerelease software whose endpoints, parameters, and behavior can change during the beta. It might not be suitable for production use.